**Bucket goes down. Do my Claude requests fail right away? Workspace has Enterprise Frontier Safeguards on.**

Not immediately. When Anthropic can't write Sealed Safety Data (the prompts, responses, and model reasoning encrypted for automated safety monitoring) to your customer-owned bucket, requests to the workspace continue to work through a grace period of up to 24 hours. Once that period ends, Anthropic might refuse them.

The grace period is the same whether the bucket is on Amazon S3 or Google Cloud Storage. "Up to 24 hours" is a ceiling, so don't plan on getting the full day. Enterprise Frontier Safeguards is in beta.